Generating a 200K-token document in one response is beyond what a synchronous Messages API call to Claude Sonnet 5.5 permits, because that path stops at 128K output tokens. The Message Batches API offers a beta ceiling of 300k output tokens. Claude Sonnet 5.5 supports it, as do Claude Sonnet 5, Claude Sonnet 4.6, Claude Haiku 5.5, and the Opus versions Claude Opus 5.5, 5, 4.8, 4.7 and 4.6. The higher limit requires the beta header `output-300k-2026-03-24`.